# Three levels of spans around a Claude API call in Go

In OpenTelemetry, a span records one unit of work, and a trace is a set of spans linked by parent and child relationships. A Go application that calls the Claude API through the Anthropic Go SDK can link three levels of work: its own operation, the SDK call, and the API's handling of the request.

The levels connect by containment. When the SDK is called from inside one of the application's spans, the application span contains the SDK span, and the SDK span in turn contains the API span. Each of the two links has its own requirement.

**From application span to SDK span.** Starting a span in Go returns two values, a context and the span. The returned context is the one that goes to the SDK call:

```go
ctx, span := otel.Tracer("my-service").Start(ctx, "summarize_issues")
defer span.End()

message, err := client.Messages.New(ctx, params)
```

Here `"my-service"` names the tracer and `"summarize_issues"` names the application's span. Ending that span is the application's job, which `defer span.End()` handles when the function returns.

**From SDK span to API span.** This link crosses the network, and the `traceparent` request header carries it. The Anthropic Go SDK sends that header only if a propagator, the component that writes trace context into headers, has been registered. OpenTelemetry for Go starts with no propagator registered, so the application adds one during setup:

```go
otel.SetTextMapPropagator(propagation.TraceContext{})
```

If that line is missing, requests leave without `traceparent`, and Claude API spans cannot join the application's trace.